The `user_id` segment of `POST /v1/organizations/users/{user_id}/sign_out`, the Admin API's beta endpoint for signing a Claude Enterprise member out everywhere, takes the member's `id`. That value comes from the member list, `GET /v1/organizations/users`. On success the endpoint returns 200 with the member object, whose role and other fields are the same as before:

```json
{
  "type": "user",
  "id": "user_01AbCdEfGhIjKlMnOpQrSt",
  "email": "jane@example.com",
  "name": "Jane Smith",
  "role": "user",
  "added_at": "2026-06-12T09:14:03Z"
}
```